**Q: Is there a size ceiling if I run a huge document set through the tabular-review skill into Google Sheets?**

There is: Google Sheets has a 10 million cell limit. The tabular-review skill in the corporate-legal plugin of Anthropic's claude-for-legal repository lists this among its Sheets-specific gotchas and says a legal review won't normally hit it. For very large jobs, though, it tells Claude to warn the user. The example it gives is someone trying to grid 50,000 documents with 30 columns plus source columns, which is the kind of request that should prompt the warning.